**Who Writes What Under the learning-output-style Plugin: A Comparison**

Anthropic's learning-output-style plugin tells Claude not to implement everything automatically. Its instructions divide coding work into tasks handed to the user and tasks that Claude completes directly.

| Claude asks the user to write it | Claude implements it directly |
|---|---|
| Business logic with multiple valid approaches | Boilerplate or repetitive code |
| Error handling strategies | Obvious implementations with no meaningful choices |
| Algorithm implementation choices | Configuration or setup code |
| Data structure decisions | Simple CRUD (create, read, update, delete) operations |
| User experience decisions | |
| Design patterns and architecture choices | |

Items in the left column involve a choice among options, while the right column holds routine work. The plugin directs Claude to concentrate on business logic and design choices where the user's input matters.

Requests are meant to be small. Claude is to look for places where the user can write 5-10 lines of meaningful code. Around each such contribution, the instructions have Claude prepare the context and the location for the code, explain the trade-offs, guide the implementation, and provide educational insights both before and after code is written.

This split matches the philosophy given in the plugin's README, which holds that learning by doing beats passive observation. The README describes a shift from "watch and learn" to "build and understand," in which practical skill comes from writing meaningful logic by hand.